# Troubleshooting: a custom skill for Claude is slow or uses too many tokens

A custom skill is a folder of instructions, scripts and supporting files, centered on `SKILL.md`, that you upload through the Claude API. If one works correctly but performs poorly, match the symptom to a remedy that the Claude Cookbook recommends.

**Skill discovery is slow.** Look at the frontmatter, the metadata in `SKILL.md` that holds the `name` and `description` fields. Minimal frontmatter is what speeds up discovery. Compare yours with the Cookbook's sizes, 64 characters for the `name` and 1024 for the `description`, and cut anything beyond what those fields need.

**Token usage is higher than expected.** Two things are worth checking.

First, measure `SKILL.md`. The target is under 5,000 tokens. The file should still be comprehensive, so the fix is tighter writing and relocation, not dropping necessary instructions. Additional documentation has its own recommended home in `REFERENCE.md`.

Second, see when the skill refers to its other files. Lazy loading means referencing a file only when it is needed, and it is the strategy aimed at reducing token usage. Suppose a financial analysis skill has a long `REFERENCE.md` that matters for only a few kinds of question. The skill should point to that file for those questions and leave it alone for the others.

**Responses take too long.** The caching strategy for custom skills is to reuse skill containers. If your application starts fresh each time, reusing a container is the recommended route to faster responses.

After any change, keep monitoring token usage and performance to see whether the symptom has gone.